A vendor sells a spam filter for community forums, and customers run it on different clouds. The vendor needs one list of Claude models that can give a verdict with no reasoning first.

The feature is turning off thinking, set through `thinking.type` on the Messages API. One list covers the Claude API, Amazon Bedrock (bedrock-runtime), Claude Platform on AWS, Claude Models on Google Cloud (Anthropic managed and Google managed) and Microsoft Foundry (hosted on Anthropic):

- Claude Opus 5, Opus 4.8, Opus 4.7, Opus 4.6 and Opus 4.5
- Claude Sonnet 5.5, Sonnet 5 and Sonnet 4.6
- Claude Haiku 5.5 and Haiku 4.5

Claude Opus 5 and Haiku 5.5 take `disabled`, and Claude Sonnet 5.5 takes `between_tools`, each at `high` effort or lower. Amazon Bedrock and Microsoft Foundry (hosted on Azure) have shorter lists.